Reviewing work before it is deployed and debugging it systematically are two Atlassian Forge tasks served by a skill bundle in the Claude marketplace. The marketplace listing calls them "pre-deploy review" and "systematic debugging". Both belong to the Atlassian Forge Skills plugin, which pairs skills for Forge with Forge MCP configuration.